**Annotated log: three conversations, three removed thinking blocks**

A team replays Claude Messages API conversations with the beta header `thinking-binding-controls-2026-08-01` and `thinking.block_binding.prefix_mismatch_behavior` set to `"drop_block"`. Preserved thinking ties every `thinking` block's `signature` to the system prompt, tools and messages that came before it, and to the model that wrote it. The team logs the `input_transformations` entries that responses return. These illustrative lines come from separate conversations:

```text
conv-a {"type": "thinking_dropped", "path": "messages.7.content.0", "reason": "prefix_binding_mismatch"}
conv-b {"type": "thinking_dropped", "path": "messages.3.content.0", "reason": "model_binding_mismatch"}
conv-c {"type": "thinking_dropped", "path": "messages.1.content.0", "reason": "organization_binding_mismatch"}
```

An entry covers a single block and has three fields: `type`, `path` and `reason`. To resolve `path`, open the request body that was sent, because it indexes `messages` as the client submitted the array.

**conv-a** is the line that calls for a code change. `prefix_binding_mismatch` says that history already sent to the API differed when it came back, so something in the harness rewrote it.

**conv-b** switched models mid-conversation, and the new model cannot read the earlier block. `model_binding_mismatch` does not point to a bug in the application.

**conv-c** replayed a block under a different account. The API reports `organization_binding_mismatch` when another account sends a block from Claude Fable 5.2, Claude Mythos 5.2, Opus 5.6, Sonnet 5.5+ or Claude Haiku 5.5.

The three lines share one billing outcome. `thinking_dropped` means that the API removed the block, and a removed block is not billed under any of the three reasons.